**Q: I'm building my first Zoom Team Chat API app. After a user signs in, what am I supposed to keep in my database?**

Keep three values for each user. The token management example for the Team Chat API, part of the partner-built Zoom plugin in Anthropic's knowledge-work-plugins GitHub repository, lists them:

- `access_token`
- `refresh_token`
- `expires_at`

Storage is per user, so each person who authorizes the app gets their own set of these three fields. The example specifies that `expires_at` is an absolute timestamp, meaning a fixed point in time and not a count of seconds remaining. Storing it that way lets the app compare it directly with the current time, as in the example's proactive refresh check `now >= expires_at - 60s`.